A commercial counsel notices that a new supplier's contract is governed by a different law from the one her team's standard terms assume. She wonders whether her usual asks would even hold up there.

The jurisdiction delta check is meant for this. It belongs to the vendor-agreement-review skill in the commercial-legal plugin of Anthropic's claude-for-legal repository. The skill's reason is that a playbook, the team's set of standard positions, applies one governing-law preference globally while enforceability varies materially. Claude is told to check the contract's actual governing law against the top divergences (non-solicits and non-competes, auto-renewal, liability exclusions, indemnification and confidentiality term) before accepting playbook positions at face value.

On a conflict, the instructed flag is: "Your playbook prefers [X], but this contract is governed by [Y] law where [X] is [unenforceable / restricted / subject to statutory override]. `[jurisdiction — verify]`"